**World Monitor plugin for Claude: news headlines only, right?**

No, news is one of six kinds of content. The World Monitor plugin, listed in the Claude marketplace, provides world news briefs, country risk, armed conflict, maritime chokepoints, natural hazards and market snapshots. All six come from the World Monitor MCP server, which is the plugin's data provider. Someone interested in shipping routes would look to the maritime chokepoints coverage, while someone following a particular nation would look to country risk or armed conflict. The marketplace listing groups these categories under the description "Source-backed global intelligence in Claude."